Nested teams, where a subagent coordinates its own set of subagents, are outside what Claude Managed Agents multiagent sessions (beta) permit. Only a single level of delegation exists, running from the coordinator to the agents on its roster. In configuration terms, an agent placed on that roster has to be defined without its own `multiagent` field.